The `tool_choice` form of `invalid_request_error` is resolved by editing one of two places in a Claude API request. It arises in programmatic tool calling, where Claude's code calls tools via the code execution tool (`code_execution_20260120` or later), when `tool_choice` names a tool callable only from code. One option removes the tool from `tool_choice` and lets Claude call it from code. The other adds `"direct"` to the tool's `allowed_callers`:

```json
{ "allowed_callers": ["direct", "code_execution_20260120"] }
```